**Q: What does Coinbase gain by running Claude on more than one cloud?**

Anthropic's case study credits Coinbase's multi-cloud strategy, meaning its use of Claude across different cloud platforms, with several benefits in the volatile crypto market. It ensures high availability and effective load balancing. It enhances security through redundancy. It also optimizes performance and cost by managing AI model quotas across the platforms.

Varsha Mahadevan, Senior Engineering Manager at Coinbase, said Anthropic's multi-cloud solution "stands out for its scale, performance and security," and added: "It exceeded our performance benchmarks and met all our security requirements, making it the ideal solution."